At a logistics firm where Microsoft's identity service controls who reaches the company's GitHub repositories, backend developer Natalia tries to start a cloud session from the Claude Code prompt with `/autofix-pr`. It stops with:

```text
Your GitHub organization's identity provider (Microsoft Entra ID) has a Conditional Access policy that is blocking Claude. Ask your GitHub Enterprise or Entra ID admin to allow Claude in that policy.
```

Before creating a cloud session, Claude Code checks whether Claude can access the repository on GitHub, and GitHub refused because of the Conditional Access policy. The change belongs to an administrator: Natalia asks her GitHub Enterprise or Microsoft Entra ID administrator to allow Claude in that policy. When the administrator confirms the change, she runs the command again.